Five carveouts, meaning exclusions from confidentiality duties, should all appear in a non-disclosure agreement: public knowledge, prior possession, independent development, third-party receipt and legal compulsion. Conditions attach to several. Information must have become public through no fault of the receiving party, independent development must happen without using or referring to the confidential information, and third-party information must be received rightfully and without restriction. This all-five expectation is criterion 4, "Standard Carveouts," in the triage-nda skill of the Legal plugin in Anthropic's knowledge-work-plugins repository on GitHub.